An auto-fix request fails when the pull request it targets is being watched by PR Steward, the Claude agent in public beta for Team and Enterprise plans. Both features deal with failing checks and review comments, auto-fix in your own sessions and PR Steward on behalf of the organization. If an auto-fix request fails, look for the `claude-pr-steward-watching` label on the GitHub pull request, which shows that PR Steward is watching it.